Anthropic's Cyber Verification Program accepts applications from account owners and admins who want to give their security teams access to Claude models for cyber defense in AWS GovCloud (US). Anthropic described this route on November 30, 2026, when it announced that verified U.S. public sector security teams can use Claude Mythos 5.2, Claude Opus 5.5 and Claude Sonnet 5.5 there through Amazon Bedrock.